**Migration checklist: replacing compaction with tool-result clearing in Go**

An application built on the Anthropic Go SDK may start with compaction and later switch to clearing old tool results. Both are beta context edits of the Claude API, sent through `client.Beta.Messages.New`, but each has its own beta identifier, so two lines of configuration must change together.

**Before.** Compaction pairs the `compact-2026-01-12` beta with an empty `BetaCompact20260112EditParam`:

```go
Betas: []anthropic.AnthropicBeta{"compact-2026-01-12"},
ContextManagement: anthropic.BetaContextManagementConfigParam{
    Edits: []anthropic.BetaContextManagementConfigEditUnionParam{
        {OfCompact20260112: &anthropic.BetaCompact20260112EditParam{}},
    },
},
```

**Step 1: change the beta.** The compaction identifier does not cover the clearing edits. `BetaClearToolUses20250919EditParam` needs `context-management-2025-06-27`, and so does its sibling `BetaClearThinking20251015EditParam`. For tool-result clearing, the SDK offers the constant `anthropic.AnthropicBetaContextManagement2025_06_27`.

**Step 2: change the edit.** Replace the `OfCompact20260112` entry with one that sets `OfClearToolUses20250919` to a pointer to the clearing struct.

**Step 3: fill in the settings.** One example configuration uses an input-token trigger of 30000, a keep value of 3 tool uses, and a clear-at-least value of 5000 input tokens.

**After.**

```go
Betas: []anthropic.AnthropicBeta{anthropic.AnthropicBetaContextManagement2025_06_27},
ContextManagement: anthropic.BetaContextManagementConfigParam{
    Edits: []anthropic.BetaContextManagementConfigEditUnionParam{
        {OfClearToolUses20250919: &anthropic.BetaClearToolUses20250919EditParam{
            Trigger:      anthropic.BetaClearToolUses20250919EditTriggerUnionParam{OfInputTokens: &anthropic.BetaInputTokensTriggerParam{Value: 30000}},
            Keep:         anthropic.BetaToolUsesKeepParam{Value: 3},
            ClearAtLeast: anthropic.BetaInputTokensClearAtLeastParam{Value: 5000},
        }},
    },
},
```

Before merging, confirm that `Betas` and `Edits` agree: a clearing edit sitting beside only `compact-2026-01-12` is missing the beta it requires.